**After the Contribution: support, warranties and notice in the Claude for Legal CLA**

Claude for Legal is a project owned and managed by Anthropic, PBC. Its Individual Contributor License Agreement (CLA) v2.2, kept as CLA.md in the anthropics/claude-for-legal GitHub repository, uses "Contribution" to mean an original work of authorship, including modifications or additions to an existing work, that a contributor intentionally submits to Anthropic for inclusion in, or documentation of, its products. Sections 6 and 8 describe where a contributor stands once such work is submitted.

Support is voluntary. Under section 6, titled Support and Warranties, nobody is expected to support their Contributions beyond the extent they desire. A contributor who chooses to help may do so for free or for a fee, and declining altogether is equally permitted.

Section 6 also disclaims warranties. Contributions are provided on an "AS IS" basis, with no warranties or conditions of any kind, whether express or implied. Four are named, without limiting the disclaimer to them: title, non-infringement, merchantability, and fitness for a particular purpose. The disclaimer holds unless applicable law requires otherwise or something else is agreed to in writing.

Section 8, titled Notification, states a duty that the contributor does accept. Elsewhere in the CLA the contributor makes representations, for example that they are legally entitled to grant the license (section 4) and that each Contribution is their original creation (section 5). If the contributor becomes aware of facts or circumstances that would make these representations inaccurate in any respect, they agree to notify Anthropic, PBC.